Before a product launch, the maintainer of a live customer-chat widget hesitates to add cache-miss debugging to production traffic, fearing that a failed comparison could break a customer's reply. Cache diagnostics on Claude's Messages API is best-effort and never blocks or fails a request. When diagnostic information is not available, the response reports a `cache_miss_reason` of type `unavailable`. When the comparison with the previous request was still running, it returns `cache_miss_reason: null`. Her Python SDK code needs only to tolerate those values, where `response` comes from a request that included the `diagnostics` object:

```python
if response.diagnostics is not None:
    reason = response.diagnostics.cache_miss_reason
    if reason is None:
        print("Comparison pending; check the next turn")
    elif reason.type == "unavailable":
        print("No diagnostic information for this request")
```

The reply content is delivered in either case.